To locate a document by its content, even when it is a scan, and then see where an extracted value sits in the original, Claude can use a marketplace plugin that covers both steps. Search draws on full text, optical character recognition (OCR), meaning and entities. Reading covers text and extracted fields, with every value tied to its position in the original document. These are capabilities that PaperOffice lists for its Claude plugin.